Ten seconds is the gap to leave between two tests of the same telemetry destination, an OpenTelemetry destination registered for an organization through the Claude API. Repeating the test sooner than 10 seconds can bring back status 429. The rule belongs to `POST /v1/organizations/telemetry_destinations/{destination_id}/test`, which the beta Organization reference calls Test a Telemetry Destination.